**How to set up OpenTelemetry API tracing on Claude Platform**

API tracing is the form of Claude Platform's OpenTelemetry support that is configured by adding a telemetry destination. These steps outline the work.

1. Pick the route for adding the destination. You can do it in the Console, or you can do it through the Admin API, the API for organization management.
2. Select the workspaces for the destination. If you first need to see which workspaces exist, workspaces can be listed via API. They can also be created and archived that way, and their members can be managed via API too.
3. For a scripted setup, use the telemetry destinations API. It is a beta API at the organization level, and it offers create, list, update, delete and test requests covering telemetry destinations and their workspaces.
4. Send a test request for the destination once it exists.
5. Read the response fields. Responses from the telemetry destinations API include `state` and `delivery_health`.
6. Decide whether to use `traceparent` propagation, which API tracing supports.
7. Review the delivery rules, the limits and the delivery errors that belong to API tracing before you rely on the data.

Later changes go through the same beta API. An update request modifies a destination, a list request shows what the organization has configured, and a delete request removes a destination that is no longer wanted.